# Design note: where secrets, credentials and state live in Claude apps gateway on AWS

This note covers Anthropic's AWS example deployment of Claude apps gateway, which is a working example for customer-managed infrastructure rather than a supported production setup.

**Model access.** Developers never receive model credentials. They sign in to the gateway, a private HTTPS endpoint on your network, through your identity provider. Their Claude Code sessions then reach Claude models on Amazon Bedrock using the gateway's IAM role.

**Stored secrets.** AWS Secrets Manager holds three values that the gateway reads:

| Secret | Relates to |
|---|---|
| JWT signing key | The gateway's JWT signing |
| OIDC client secret | OpenID Connect sign-in against your identity provider |
| Postgres URL | The connection to the gateway's store |

**State.** The store is an Amazon RDS for PostgreSQL instance that keeps session state. It sits in private subnets and is not publicly accessible.

**Changing the upstream.** The model-access arrangement above is specific to Bedrock. Claude apps gateway can also use Claude Platform on AWS as its upstream, either replacing Bedrock or running alongside it. That product is the Anthropic-operated Claude API with AWS authentication and billing through AWS Marketplace, and it takes the same position in the architecture that Bedrock does. Its upstream entry, its credentials and its IAM permissions are not the Bedrock-scoped ones, so those parts have to change. The rest of the example, including the RDS store and the three Secrets Manager secrets, carries over as it is.